An investor relations officer wants to know how a preview report will set her company's shares against its rivals. Figures 5-8 of the earnings-preview-beta report template, in the S&P Global plugin in anthropics/financial-services, handle that, all sourced to S&P Capital IQ. Figure 5 is the 1-Year Stock Price with Earnings Dates. Figure 6 shows Stock Performance vs. Competitors over one year, indexed to 100. Figure 7 charts LTM P/E vs. Competitors, the price-to-earnings ratio on the last twelve months of earnings. Figure 8 is the Competitor Comparison table, with columns for ticker, company, market cap ($B), LTM P/E, NTM P/E (next twelve months), YTD % and 1-Yr %. The subject company's row is marked with `class="highlight-row"`, which gives it a shaded background and heavier text so it stands out from its peers.